**Q: Before-and-after Python example for moving a budgeted thinking request from Sonnet 4.6 to Sonnet 5.6?**

Here is a Python SDK call on Claude Sonnet 4.6 with a thinking budget, which Claude Sonnet 5.6 rejects with a 400 error:

```python
client.messages.create(
    model="claude-sonnet-4-6",
    max_tokens=16000,
    thinking={"type": "enabled", "budget_tokens": 10000},
    messages=[{"role": "user", "content": "..."}],
)
```

The Claude Sonnet 5.6 version:

```python
client.messages.create(
    model="claude-sonnet-5-6",
    max_tokens=16000,
    thinking={"type": "adaptive"},
    output_config={"effort": "medium"},
    messages=[{"role": "user", "content": "..."}],
)
```

Three things differ. The model ID changes, `thinking` becomes `{"type": "adaptive"}` with no `budget_tokens`, and a new `output_config` argument carries the effort level. Besides `"medium"`, effort accepts `"max"`, `"xhigh"`, `"high"` or `"low"`. A 10,000-token budget doesn't translate to any particular level, so begin with `medium` and try two or three.